**A blind spot in marketplace previews**

Previewing a synchronization with the Plugins API for Claude Enterprise cannot confirm every plugin. Where a plugin's source sits on a host other than GitHub, neither `validate_repository` nor `validate_archive` downloads it, so any problem in that source stays unknown until the marketplace's actual synchronization examines it. To spot the affected plugins, look through the report's warnings: such a plugin is normally flagged with `marketplace_validate_source_not_checked`.